A new on-call engineer at a logistics company gets paged on his second shift. A release has shown "in progress" for far longer than usual, and he isn't sure which playbook applies.

The deploy-rollout triage reference in Anthropic's On-Call Kit covers this case. It is an example playbook with fictional content that teams replace, and it lists five symptoms:

1. A stuck deploy, with the pipeline saying "in progress" far past the usual window.
2. A post-deploy regression, where error rate or latency moved right after a rollout.
3. Deploy-notification silence: the deploys feed went quiet while changes are clearly landing, or deploys stopped and nobody was told.
4. Config that "reverted itself", meaning a manual fix vanished within hours.
5. A misbehaving rollout ramp: the canary looks fine but the full ramp doesn't, or the ramp stalled between steps.

His stuck release matches the first symptom.